A `mask` entry written in a project's `.claude/settings.json` or `.claude/settings.local.json` is not honored by Claude Code, and the same goes for `allowPlaintextInject`, `awsPairs`, and `sigv4`. These four take effect only when they come from `~/.claude/settings.json`, managed settings, or the `--settings` flag. They are exceptions within `sandbox.credentials`, the object for protecting credentials from sandboxed commands, which is otherwise allowed in all four settings files. Its `preset` key follows a separate scope rule, limited to user or managed settings.